Memory is tight on the small computer behind a museum kiosk, which passes each piece of Claude's exhibit commentary to the screen and then discards it. The Python developer never uses the completed reply and asks whether the SDK has to keep building one. It does not. The Anthropic Python SDK offers two ways to stream from the Claude API. The recommended helper, `client.messages.stream()`, accumulates state so that it can offer `text_stream` and `get_final_message()`. The alternative, `client.messages.create(..., stream=True)`, returns only the raw event iterator and uses less memory.

The kiosk matches the case for the second form: it needs only raw events and wants lower memory use. The cost is that no final message is accumulated, so a later feature such as saving full commentaries would require assembling the message yourself or returning to `messages.stream()`.